A working bucket key doesn't let Anthropic decrypt certain stored content once your customer-managed key (CMEK) has stopped working. The reason is layering: in a Claude Console workspace with customer-owned storage and a CMEK, Anthropic applies the CMEK before this content reaches your bucket, and the storage service adds the bucket's key on top of the stored object. The data type handled this way is Sealed Safety Data.